During a live product launch, a retailer's support agent is mid-conversation when the blue model sells out. The developer wants the agent to stop recommending it in this conversation, and he reaches for the system prompt to edit it.

In Claude Managed Agents (beta), the agent's configured `system` field, which holds those standing instructions, is fixed for the session's lifetime. A session update can't rewrite it, since only `tools` and `mcp_servers` can change after creation.

The mechanism that fits is a `system.message` event. On models that support it, sending this event appends system-level guidance to a session already underway, so he can add a note about the sold-out item while the original `system` text stays in place. Support depends on the model, so he should confirm it for the one his session uses. Future sessions can start with different `system` text through agent configuration overrides at creation.